Subscribers on Max, Team, and Enterprise plans gained a way to have Claude Code split a large job among many parallel subagents, according to a Claude changelog entry dated May 28, 2026. Anthropic released this capability as a research preview and tagged the entry Beta. Its name is dynamic workflows.